A construction firm's spending report began life as a shell script full of bracketed URLs. The team is now rewriting it as a Go service and wants to know where each piece of the old query goes.

For Usage and Cost Analytics API reports by project and project tag (beta, header `analytics-usage-cost-2026-08-24`), the SDK and the `ant` CLI offer three parameters:

| Parameter | Go SDK | `ant` CLI | Takes |
| --- | --- | --- | --- |
| `group_by` | `GroupBy` | `--group-by` | The text after `group_by[]=` |
| `claude_project_ids` | `ClaudeProjectIDs` | `--claude-project-id` | Project IDs |
| `tags` | `Tags` | `--tags` | Keys and values nested under `claude_project` (Go: `ClaudeProject`) |

In JSON, a tag filter looks like this:

```json
{"claude_project": {"site": ["harbor-bridge"]}}
```

The SDK and the CLI put the same forms in the URL, so a tag filter's key and value can still appear in request logs after the rewrite.